An infrastructure contractor for a hotel group is writing a script that explains why Claude is on or off in each Slack channel. One possible origin is the channel as it appears under a different workspace, and he needs to know what identifies it.

With the Anthropic Terraform provider (public beta), the `anthropic_beta_claude_tag_slack_channels` data source reports the origin of the on/off value in `items.sources.enabled`. The level he is asking about is `slack_grid_channel`. It holds a read-only `slack` block with Slack's own identifiers for the channel under that other workspace. `channel_id` starts with `C` or `G`, such as `C0456EFGH`, and `workspace_id` starts with `T`, such as `T0123ABCD`.

His script should treat this level separately from `slack_channel` and `slack_parent_channel`, which carry a `slch_` identifier instead. The paths are:

```
items.sources.enabled.slack_grid_channel.slack.channel_id
items.sources.enabled.slack_grid_channel.slack.workspace_id
```